**My script crashed because some entries from `claude agents --json` have no `pid`. Isn't every Claude Code session supposed to have one?**

No. `pid` and `status` are included only while the session's process is alive, and a background session can be listed with no process. Treat both as optional. When present, `status` is `busy`, `waiting` or `idle`.

`sessionId` and `name` are conditional too: they appear when set. `sessionId` is the full session UUID, which you can pass to `claude --resume`. Don't assume a person chose the `name`, because Claude Code assigns one to an interactive session you haven't named. The command is part of agent view, which is in research preview.